# How to find the Claude Desktop keys for an inference gateway

An administrator who routes Claude Desktop through a gateway works with managed configuration keys. MDM key names are used for plist or registry deployment, and JSON shapes are used for local-file or bootstrap remote configuration.

1. **Start with the provider keys.** The baseline configuration, listed under v1.3036.0 (2026-04-16), included the enum `inferenceProvider`, the model list `inferenceModels` (an array of strings or objects) and the string `deploymentOrganizationUuid` for the organization UUID. The same baseline held two gateway strings, `inferenceGatewayBaseUrl` and `inferenceGatewayApiKey`.

2. **Choose the auth scheme.** Release v1.3036.0 added the enum `inferenceGatewayAuthScheme`, with four values:

```json
{
  "inference": {
    "credential": {
      "authScheme": "<auto|x-api-key|bearer|sso>"
    }
  }
}
```

3. **Describe the gateway's SSO identity provider, if it has one.** Release v1.6889.0 (2026-05-08) added the object `inferenceGatewayOidc`, which describes that provider through OIDC (OpenID Connect):

```json
{
  "inference": {
    "credential": {
      "oidc": {
        "issuer": "<string>",
        "authorizationUrl": "<string>",
        "tokenUrl": "<string>",
        "clientId": "<string>",
        "scopes": "<string>",
        "redirectPort": "<integer>",
        "bearerTokenType": "<id_token|access_token>",
        "appendOfflineAccess": "<boolean>"
      }
    }
  }
}
```

4. **Set a helper script, if one is used.** The baseline string `inferenceCredentialHelper` held the helper script, and the integer `inferenceCredentialHelperTtlSec` held that script's TTL (time to live).

5. **Cap token use.** Two baseline integers covered this. `inferenceMaxTokensPerWindow` set the maximum tokens per window, and `inferenceTokenWindowHours` set the token cap window.